An enablement lead is training reps who handle a mixed list: companies testing the product, long-standing customers and companies that have never bought. The reps keep applying one checklist to everyone, and she wants to teach them what to look at first.

Her answer is in the signals guide of the Common Room plugin's account-research skill, whose fourth interpretation principle is "Contextualize against account stage." For an account in a trial, conversion signals dominate. For a mature customer, the signals that matter concern expansion and churn risk, the danger of losing the customer. For a prospect, intent signals are paramount; this 3rd-party category includes hiring for relevant roles, funding announcements and tech stack changes. She can teach reps to identify the stage first and then weigh the signals accordingly: conversion for trials, expansion and churn risk for mature customers, intent for prospects.